**Q: CodeRabbit's AI fixes: do they get used, or mostly ignored?**

By CodeRabbit's account, most of them get used. In Anthropic's case study on the company, CodeRabbit reported a 70% implementation rate for its AI-powered fixes. CodeRabbit is a code review platform that uses Claude to analyze code and suggest improvements, and it offers one-click fixes for faster bug resolution. The 70% figure is CodeRabbit's own reported number, and it is separate from the two other percentages in the same case study, which are 86% faster code delivery and a reduction of over 60% in code review issues.